**Channel limit or availability gap?**

A refused oversized message, a refused burst, a throttled loop and a stalled reply chain have one thing in common: the cause is the channel that carries text between Claude Code sessions. Changing the operating system or provider does not remove these behaviors, nor the plain-text-only rule, because they hold everywhere the feature runs. Platform and provider gaps are a different category. For example, Claude can't find cloud sessions or sessions on other machines with an API key or on Amazon Bedrock. The first group makes up the limitations of cross-session messaging, and the second describes its availability.